To stay safe against retries, the developer of a veterinary clinic note-taker calls the "create customer record" endpoint every time a clinic opens its payment settings, passing the clinic's internal ID and expecting to get the same record back.

That assumption fails on the Claude API. In Linked billing (Claude Platform OAuth, in beta), the record is a user profile, which stands for one customer and tells Anthropic whom to bill. Every create request makes a new profile, even when it repeats a `reference_id`, the field that carries your own customer ID. A clinic that opens settings five times would end up with five profiles.

The fix is to create the profile a single time and save the returned `id` with the clinic's record in your database. On later visits, read the stored ID and skip the create call.